A game designer doubts that any AI can make something players actually enjoy, since code that runs correctly can still be dull. Sett, which builds interactive mini-game ads for mobile studios, set its requirement for a model around exactly that gap. Yoni Blumenfeld, CTO and Co-Founder at Sett, put it this way in Anthropic's case study: "We needed a model that could go beyond pure logic to understand abstract concepts like 'taste' and create an end product that is genuinely attractive and fun for users." The case study lists among Sett's results with Claude creative coding that understands concepts like "taste" and user appeal, with Opus 4.5 as the core model doing that work.